**Two dated headers in my `ant` trace. Which one is the version?**

*I've used HTTP APIs for years, but the debug output for listing agents has two different dates, and I keep mixing them up.*

Look at the header names. An example trace from `ant --debug beta:agents list` contains these two lines:

```text
Anthropic-Beta: managed-agents-2026-04-01
Anthropic-Version: 2026-10-21
```

The version header is `Anthropic-Version`, and its value in this example is `2026-10-21`. The other line is the beta header, which the `ant` CLI adds automatically because agents are a beta resource under the `beta:` prefix. To check what your own installation sends, run the same command: `--debug` prints the exact request headers to stderr, with API keys redacted.